The security policy of Claude for Financial Advisors, Anthropic's plugin of Claude Cowork workflows for advisors, lists what a vulnerability report should contain. It asks for a description of the issue, steps to reproduce it, its potential impact, and a suggested fix. Only the last item is conditional: the policy requests a fix "if you have one." Reports of validated vulnerabilities are sent through Anthropic's HackerOne submission form.